**`output_format` error handling in the Python Claude Agent SDK**

`ClaudeAgentOptions(output_format={"type": "json_schema", "schema": schema})` asks `query()` for schema-validated JSON, and the `async for` loop goes inside `try/except`. For a `ResultMessage`, use the data only if the subtype is `"success"`, `is_error` is false, and `structured_output` is present. An `elif` handles `"error_max_structured_output_retries"`, and the `else` covers other errors or missing output.

```python
import asyncio
from claude_agent_sdk import query, ClaudeAgentOptions, ResultMessage

schema = {
    "type": "object",
    "properties": {"name": {"type": "string"}, "email": {"type": "string"}},
    "required": ["name"],
}


async def main():
    try:
        async for message in query(
            prompt="Extract contact info from the document",
            options=ClaudeAgentOptions(
                output_format={"type": "json_schema", "schema": schema}
            ),
        ):
            if isinstance(message, ResultMessage):
                if (
                    message.subtype == "success"
                    and not message.is_error
                    and message.structured_output
                ):
                    print(message.structured_output)
                elif message.subtype == "error_max_structured_output_retries":
                    print("Could not produce valid output")
                else:
                    print("Run ended with an error or without a structured output")
    except Exception as error:
        print(f"Session ended with an error: {error}")


asyncio.run(main())
```